A marked-up model and a draft first-take note, ready for the analyst to review and edit before the market opens, are the products of an overnight process built on Claude. To produce them, a scheduled agent uses connectors on earnings night to read the release, transcript and filings, checks the results against both consensus and the team's own model, and then updates the model and writes the draft. Anthropic's guide "The AI investment firm" calls this use case "Processing events overnight."